`<system-note></system-note>`, with nothing between the tags, is something a Compliance API remote session transcript can contain. Anthropic adds such tags around text meant for Claude, and the transcript may drop some or all of that text while keeping the tags themselves. No field reports that anything was dropped. The empty pair is also not proof of an omission. Remote session transcripts are available only to Claude Enterprise organizations.